**"201 but pending" after creating a Zoom user**

"201 but pending" is an entry in the common errors table of the Zoom plugin's "User and Meeting Creation Chain" guide (anthropics/knowledge-work-plugins repository). It describes a user creation request that returns 201 while the Zoom user is still pending, because the user needs to activate. The guide offers two solutions: use the `autoCreate` action, which creates a pre-activated user, or wait for activation.